A 50% drop in cost and a 20-30% drop in monthly customer churn are two outcomes that Anthropic's case study reports for the writing platform Lex once it had fully implemented Claude. The cost saving is a comparison between models: Nathan Baschez, who founded Lex, said the reduction was relative to a competitive model the company had used before.